**A scheduled task skipped a run and switched itself off**

When claude.ai skips an upcoming run of a Claude Code cloud scheduled task and leaves the task turned off, one possible reason is the model the task uses: on your plan, that model may require usage credits. Open the detail page for the task and decide between two options. Either pick a different model before re-enabling it, or simply re-enable it and let runs use usage credits. Scheduled tasks, which are in research preview, flag this situation with a usage credits notice.